Values such as 2.5 or 40 aren't valid as a file size limit in the beta file checks of Inference hooks for Claude Enterprise. Only whole numbers from 1 to 30 are accepted, so the default of 30 can be lowered but never raised, and 1 MB is counted as 1,048,576 bytes. The field is **Largest file size (MB)**, and the limit that it holds stops applying when an organization turns **Check files** off.